The `agent.custom_tool_use` event appears in a Claude Managed Agents session stream (beta) when the agent calls a custom tool, and it carries the call's `name`, `id` and `input`. An async tools client starts the tool in the background on this event, can then send another user message, and goes on reading. In the Python below, `deploy` and `send_message` are the program's own functions: one runs the tool and returns its result, the other sends a `user.message`.

```python
for event in stream:
    match event.type:
        case "agent.custom_tool_use" if event.name == "deploy":
            threading.Thread(target=deploy, args=(event.id, event.input)).start()
            send_message("While that runs, draft the release note.")
```